"Ask every time" is the default permission mode for Claude's saved logins, the website usernames and passwords that Claude uses to sign in for you in its browser. Every saved password is encrypted at rest with AES-256-GCM under a per-login key that Anthropic holds, and this mode adds a second lock. The password is encrypted again with AES-256-GCM, using a key that your passkey unlocks and that Anthropic doesn't hold. Saved logins are in beta and are rolling out gradually on Pro, Max, and Ultra plans in the US.